Closing a gap, risk-accepting it, or citing it in an attestation, board report or regulator response all call for one prior check in Anthropic's Regulatory Counsel plugin: confirming the underlying rule on Westlaw, on the firm's research platform or on the issuing authority's website. The plugin's stated reason is that its citations come from AI, via reg-feed-watcher and policy-diff, with no primary-source check, and AI-generated regulatory citations are "sometimes fabricated, misquoted, or stale." That caution is printed in the status report template of the regulatory-legal gap-surfacer skill.